# Multiple-choice review: Managed Agents skills

These questions cover skills, the reusable file-based expertise given to agents in Claude Managed Agents (beta, header `managed-agents-2026-04-01`).

**1. Two custom skills in one workspace are created with the same `display_name`. Is that allowed?**
(a) Yes (b) No (c) Only in Java

Answer: (a). The value need not be unique. It can be up to 255 characters, and when omitted, the `name` field in `SKILL.md` supplies it. Java and PHP spell the field `displayName`, while C# and Go spell it `DisplayName`.

**2. The 500-skill limit applies to what?**
(a) Each agent (b) Each session (c) Each model

Answer: (b). The count is the deduplicated set across all agents in the session, so a shared skill counts once.

**3. Which skills can be pinned to a specific `version`?**
(a) Custom only (b) Anthropic pre-built only (c) Both

Answer: (c). Leaving the field out gives `latest`.

**4. On which platform do agents get skills from folders?**
(a) Claude API (b) Amazon Bedrock (c) Claude Platform on AWS

Answer: (b). Amazon Bedrock uses neither the Skills API nor a GitHub repository for this. All three platforms offer the beta, as does Claude Models on Google Cloud (Anthropic managed).

**5. Which of these model IDs is supported?**
(a) `claude-mythos-preview` (b) `claude-haiku-4-5-20251001` (c) Both

Answer: (c). The other Mythos models are `claude-mythos-5-2`, `claude-mythos-5-1`, and `claude-mythos-5`. The other Haiku model is `claude-haiku-5-5`. The Fable family is supported through `claude-fable-5-2`, `claude-fable-5-1`, and `claude-fable-5`.